Each morning the Claude agent behind a fantasy-football newsletter behaves as if it had never met its league. Listing `/mnt/memory/<store-name>/` turns up nothing, and the notes it writes there are gone the next day, though every session finishes.

Check which worker serves the session. In self-hosted Claude Managed Agents, a memory store is kept by Anthropic, copied into your sandbox and synced back after changes. The worker in the `ant` CLI does not mount memory stores. It still runs a session that attaches one, so the only signs are an empty directory and no sync.

The poller can stay. Keep `ant beta:worker poll --on-work` on the host, and run the SDK worker inside the per-session sandbox by calling `EnvironmentWorker.handle_item()` (the Python name), which services one already-claimed work item. That sandbox needs Linux or macOS and a writable `/mnt/memory`.